A conflicts status of `not-run` stops the `/matter-intake` skill in the litigation-legal plugin of Anthropic's claude-for-legal repository. The skill calls it a gate and will not create `matter.md`, `history.md` or a `_log.yaml` entry until the user picks one of three paths: run conflicts now, mark them pending with an owner and due date, or bypass them with a documented rationale. "I'll do it later" is not an acceptable response, and the chosen path is captured in the record.